The `advisor_tool_result` block, which holds the advice returned by the Claude API's beta advisor tool, can be cached like any other content block in the executor model's prompt. A `cache_control` breakpoint positioned after it in a later request gets a cache hit. The result variant does not matter: `text` and `encrypted_content` cache identically, since the executor's prompt always holds the plaintext advice. This executor-side layer is independent of the tool's second layer, advisor-side caching.